Almost nothing moved on Humanity's Last Exam: typical time changed by at most 3%, and there was no clear score difference. DRACO research tasks showed more, with the typical one 17% shorter and 20% cheaper for a 1.6-point loss (95% interval 0.3 to 2.8 lower). These are the effects of adding the time-matters sentence and elapsed-time clock to a Claude Opus 5.5 agent team. Without them, that team already needed roughly half a single agent's typical DRACO time and scored 3.3 points below it (95% interval 2.1 to 4.6 lower).